Marta buys plated brackets for a small plant. Four suppliers have answered her quote request, and she wants to know how those replies become a choice she can defend.

The Claude for Manufacturing plugin handles this stage in steps 11 to 13 of its supplier-quote-request skill, described in the reference file `bid-comparison.md`. Step 11, "Ingest each bid", puts every returned bid into one record shape, defined in `shared/contracts/supplier-bid.md`. Step 12, "Compare, in code", computes the comparison from those records. Step 13, "Recommend, then record the buyer's decision", has Claude recommend and leaves the decision to Marta.

The order is fixed: the bids go into one shape, the comparison is computed from that shape, and the buyer decides. The format that the quote package asked suppliers to use is set out separately, in `bid-comparability.md`.